Halfway through the month, Diego notices that some of his toy company's Amazon campaigns are spending fast while others have barely started. His director approved a fixed total and will not raise it, so any fix has to come from moving money between campaigns.

Amazon Ads Optimizer – Automations.app, a plugin in the Claude marketplace on claude.com, has a skill for this named `amazon-ads-budget-pacing`. Pacing means the rate at which a campaign spends its budget. The listing says that the skill diagnoses Amazon Ads campaign pacing and proposes budget allocation changes within the approved total. That limit matches Diego's constraint, since the proposed changes stay inside the amount his director signed off. He installs the plugin with "Add to Claude" and can then bring the proposed reallocation to his director.